The fix for `was sent after the call ended`, a 400 error for async tools in the Claude Messages API, is to drop the `tool_result` that followed the call's final result. Its output then never gets to Claude. The same holds for content removed to clear other errors, such as text taken out from beside `tool_reference` blocks. If that output is still needed, return it as the result of a later tool call, for example a call to a tool that reports the work's status.